A backend service may have to provision and deprovision Zoom users, produce meeting reports, and create and manage an organization's meetings automatically. Two requirements come with that scenario: no user takes part, and API access covers the whole account. In the partner-built Zoom plugin for Claude (GitHub repository anthropics/knowledge-work-plugins), the use-case guide aimed at such services is "Backend Automation with Server-to-Server OAuth".